**Clear and Clear all in Rejected sign-ins**

**Clear** and **Clear all** are actions in the Rejected sign-ins list of Claude for Government, which shows tenant administrators the people who tried to sign in and were turned away. **Clear** deletes a single record, and **Clear all** removes every entry in the list. Neither action blocks anyone. If a person whose record was cleared is refused again, a fresh entry for them appears in the list.